If you keep explaining the same procedure to Claude, you can write the steps down once, and Claude applies them each time that task appears. In unified Claude, where chat and Cowork happen in the same conversation, this written procedure is called a skill. A different need is getting several of these procedures plus app connections suited to your job in one package. For that you add a plugin, which bundles skills and connectors for your role.